**How to read a connected Slack workspace with the Anthropic Terraform provider**

These steps use the `anthropic_beta_claude_tag_slack_workspace` data source. It reads a Slack workspace that your organization has connected directly or through its Slack Enterprise Grid. The provider is beta pre-release software.

1. **Choose an identifier.** The `id` argument takes the workspace's identifier, which starts with `slws_`. If you have Slack's identifier instead, pass it as `find_one_by.slack_workspace_id`. That value matches the workspace object's `slack.workspace_id`, not its `id`, and starts with `T`.

2. **Decide between stored and applied settings.** Leave `include_inherited` out, or set it to `false`, and `settings` holds only what the workspace itself stores. Set it to `true` and `settings` holds what applies in the workspace once the organization's Slack defaults are taken into account. In that case every member of `sources` names the level a value comes from.

3. **Add beta header values only if you need more.** The data source always sends `experimental-claude-tag-2026-10-21` in the `anthropic-beta` header. Anything you list in `betas` is added to that value and to the provider's own `betas`.

This block looks a workspace up by its Slack identifier and asks for the settings that apply:

```terraform
data "anthropic_beta_claude_tag_slack_workspace" "example" {
  find_one_by = {
    slack_workspace_id = "T0123ABCD"
  }
  include_inherited = true
}
```

With `slack_workspace_id`, the lookup's `data` holds that workspace alone, or nothing when the workspace is not set up.